**My plan is to get a Claude API eval working quickly and let code review catch quality problems later. A second project reuses a teammate's eval as is. Reasonable?**

Both halves need adjusting. For the eval you are writing, treat every eval health check as a construction requirement. The runner, the grader and the case set should satisfy the checks by default, not after a reviewer flags a problem. For the teammate's eval, the same checks serve as a verification pass that you run before building anything on top of it. They cover whether the cases, the scaffolding, the scoring, and the cost and latency measurements are right, and whether the eval has enough signal for your decision.